A mobile developer couldn't finish a hand check because the payment sandbox was down. She wants to record that the test was stuck rather than broken, and she isn't sure whether to use the wording displayed to users or some exact keyword.

In TestDino's manual-run tools, a case's outcome goes in the `updates.result` field, which accepts either a display form or a canonical form. The testdino-manual-runs skill in the TestDino plugin says canonical values are safest and gives these as examples:

```text
passed
failed
blocked
skipped
retest
untested
```

For her situation, `blocked` is the canonical value to choose. The display form is not rejected, but the skill's advice favors the canonical spelling. The result is changed with `update_run_test_case`, after `list_run_test_cases` has been called for the run.